Sensitivity label blocking, which stops Claude from reading documents and email that have chosen Microsoft Purview labels, has two conditions in the Claude Office add-ins. First, it is available on Enterprise plans. Second, it applies when a member signs in to Claude for Excel, PowerPoint, Word, or Outlook with an account in the Claude organization. Under those conditions, the task pane shows a message instead of working with content that has a blocked label.